**Whose permissions apply when a query runs through Omni Analytics, and who keeps track of the dashboards?**

Omni Analytics, the AI analytics platform powered by Claude, says that every query runs with the user permissions defined in your data model. Access follows what the model specifies for that user. On the content side, dashboards and apps that have been imported to Omni can be centrally managed. Omni's Claude Marketplace listing groups these two points under "Built-in security and content management." The permissions are part of what the data team manages in Omni, and connecting to Omni brings them into Claude together with the metrics and context.